**A first-time publish that went silent**

A restaurant chain is publishing a new menu-costing plugin. The Create a plugin request to the Claude Platform Plugins API never returns, and the developer starts writing code to search everything in the marketplace for a match.

The check is shorter than that: send the same create request again. A marketplace normally holds a single plugin under any given name, so the second response reveals what happened to the first attempt.

A success means that the first attempt almost certainly stored nothing. A `409 plugin_name_taken` means that the name is in use, possibly by the earlier attempt, so the plugin's creator and creation time need a look. One exception matters: after a `503` with `error_code: "registration_pending"`, the plugin was created, and the create should not be resent.